# Quiz with Answer Key: Who Retires a Claude Model, and Why

Mark each statement true or false before reading the answer.

**1. Every way of using Claude on AWS follows Anthropic's retirement dates.**
False. Claude Platform on AWS is Anthropic-operated, and the dates on Anthropic's model deprecations page apply to it. Amazon Bedrock is partner-operated and decides its own retirement schedule.

**2. A Bedrock developer has more than one model table to consult.**
True. Model tables exist for `bedrock-mantle` and for `bedrock-runtime`. The difference can matter: Claude Sonnet 4.5 was retired on Anthropic-operated platforms on November 30, 2026, yet was listed as a deprecated model on Amazon Bedrock (`bedrock-runtime`), meaning still functional but no longer recommended.

**3. The words in parentheses after "Claude Models on Google Cloud" tell you whose schedule applies.**
True. The Anthropic managed form follows Anthropic's published dates. The Google managed form is partner-operated and has its own schedule, so both the lifecycle status and the dates of a model can differ there.

**4. Anthropic currently retires models to ensure capacity for new releases.**
True.

**5. Anthropic describes retirement as free of downsides.**
False. It names three. People who value specific models have to migrate, researchers lose models needed for ongoing and comparative studies, and retirement brings risks related to safety and to model welfare.

**6. Anthropic has made no commitment about the weights of retired models.**
False. It has committed to preserving model weights long term, along with other measures described in "Commitments on Model Deprecation and Preservation".

**7. Anthropic has guaranteed that retired models will come back.**
False. It hopes to make past models publicly available again at some point. Until then, a retired model is unavailable and requests to it fail.